The person who usually handles infrastructure at a plant-care advice app is away, and a junior developer needs a start-to-finish runbook for creating the S3 bucket that will hold Claude data. With Enterprise Frontier Safeguards (EFS) on Claude Platform, the Terraform route goes in this order.

Place the Claude Console's file, unmodified, in a directory that contains nothing else; every bucket gets its own directory. Use Terraform 1.5 or later, AWS provider 5.x or 6.x (`>= 5.0, <= 6.75.0`), and credentials for the AWS account that will own the bucket. Initialize, then apply, reading the plan before accepting it:

```bash
terraform init
AWS_REGION=us-east-1 terraform apply -var "bucket_name=<bucket name>" \
  -var "organization_id=<organization id>" -var "region=us-east-1"
```

If the Console's command names a different region, substitute it in both places. Once the apply finishes, press "Test setup" in the Claude Console.